**What carries over when an existing MCP tunnel gets another install**

An MCP tunnel in Claude Enterprise can have several installs, for example one on Helm and another on Docker Compose. A further install uses the same routes, which are the names that map to internal servers.

Connectors carry over. Each MCP server needs exactly one custom connector, and its URL is made of the route name, the tunnel domain from the tunnel's page and the server's path. The route `docs`, the domain `abc123.tunnel.anthropic.com` and the path `/mcp` give `https://docs.abc123.tunnel.anthropic.com/mcp`. A server that already has a connector is skipped during the new install.

A server that still lacks a connector may need an OAuth check first. Suppose its authorization server is inside the network, or blocks Anthropic through a source-IP allowlist, and already has a tunnel route and split metadata. The check is per MCP server: `authorization_servers` in this server's `/.well-known/oauth-protected-resource` has to include that route's hostname. When it does, the Owner adds the connector in the standard way. When it doesn't, sign-in can fail, so the document is edited first.

The certificate authority (CA) check widens with each install. After a setup token, the credential that can add or revoke CAs, is revoked, the engineer prints a CA fingerprint for every install, running or stopped, including those on a shared cluster or host. Helm installs are addressed by their own name and cluster context, and Docker Compose installs by their own deployment directory. An added host uses its first host's CA. A forward proxy's CA isn't expected under **Certificates** on the tunnel's page.